The function `is_allowed` (TypeScript: `isAllowed`) in Anthropic's example URL policy for Claude's beta browser toolset accepts a URL in two cases. One is `about:blank` in any letter case, tested before anything else. The other is an `http` or `https` URL whose host equals `example.com` or `iana.org`, or ends with a dot plus one of those names. The Python lines are:

```python
ALLOWED_HOSTS = ("example.com", "iana.org")

if url.lower() == "about:blank":
    return True
# ... parse the URL into parts, then:
host = parts.hostname or ""
listed = any(host == name or host.endswith(f".{name}") for name in ALLOWED_HOSTS)
return parts.scheme in ("http", "https") and listed
```

It is an example and not a production policy.